Reading the body of a raw response works differently once the Anthropic Python SDK is upgraded from `0.x` to v1. The `.text` attribute became a `text()` method, and `.content` gave way to `read()`. Synchronous code simply calls those two methods. Asynchronous code must await them, and must await `parse()` as well, which it previously called without `await`. These edits apply wherever a request is made through `.with_raw_response`.

```python
# Before (0.x, async)
parsed = response.parse()
body = response.content

# After (v1, async)
parsed = await response.parse()
body = await response.read()
```